**The IdP OAuth client for Workforce Identity sign-in**

The native OAuth client that an administrator registers in the organization's identity provider (IdP) serves Claude Desktop on 3P's in-app Workforce Identity sign-in to Google Cloud's Agent Platform (formerly Vertex AI). It must be a public client, meaning no client authentication, and it must require PKCE, because the app does not send a client secret in this flow. The browser sign-in redirects to `http://127.0.0.1:<port>/callback`, and the operating system picks `<port>` on each sign-in unless the `redirectPort` field of `inferenceVertexWorkforceOidc` fixes it.